The Claude Code config from Anthropic's repository anthropics/cwc-long-running-agents, found in its `claude-code-config` directory, is installed with three shell commands. The first copies the `.claude/` folder into the target project, the second makes the hook scripts executable, and the third changes into the project and starts Claude Code. The path `/path/to/your/project` is a placeholder for the real project location.

```bash
cp -r .claude/ /path/to/your/project/
chmod +x /path/to/your/project/.claude/hooks/*.sh
cd /path/to/your/project && claude
```